# Questions from people who write Claude Code hooks

**How can a hook tell that it is running in a cloud session?**
Read `CLAUDE_CODE_REMOTE`. When Claude Code runs as a cloud session, the variable holds `true` without anyone setting it. Setup scripts can make the same check:

```bash
echo $CLAUDE_CODE_REMOTE
```

**Can a hook command receive the current trace context?**
Yes, under specific conditions. `CLAUDE_CODE_PROPAGATE_TRACEPARENT=1` propagates W3C trace context when `ANTHROPIC_BASE_URL` points at a custom proxy. While tracing (a beta feature) is active, Claude Code then sets `TRACEPARENT` in the environment of some local commands, and hook, Bash and PowerShell commands are among them. Model requests from the conversation and its subagents carry a `traceparent` header under the same conditions, as do `http` and `sse` MCP requests.

**Why does a `.ps1` hook run on a Windows install whose default policy is Restricted?**
Claude Code adds `-ExecutionPolicy Bypass` when it spawns PowerShell for hooks, and it does the same for tool calls and status line commands. The bypass applies at process scope and lets scripts and module imports work on such installs.

**Does that bypass defeat Group Policy?**
No. A process-scope bypass never overrides `MachinePolicy` or `UserPolicy` from Group Policy.

**How is the bypass turned off?**
Set `CLAUDE_CODE_POWERSHELL_RESPECT_EXECUTION_POLICY` to `1`. Claude Code then omits the flag for hooks, tool calls and status line commands, and the machine's effective execution policy applies. The variable can go in a settings file:

```json
{
  "env": {
    "CLAUDE_CODE_POWERSHELL_RESPECT_EXECUTION_POLICY": "1"
  }
}
```